**Do I need to block out an hour for the AI Fluency for students final quiz?**

I've done plenty of certification exams at work, and they tend to eat an afternoon. How much time should I set aside for the quiz that wraps up Claude Academy's AI Fluency for students course?

**Answer:** Far less than an hour. Claude Academy lists the final quiz of "AI Fluency for students" as taking 6 minutes. In that time you answer 8 questions that revisit the 4D Framework, using AI as a learning partner and in career planning, and what it means to be the human in the loop. A passing score is 80% or higher, and passing adds the course's completion badge to your account.